The changelog entry "Files API, Skills API, and Enterprise user management are now out of beta," published by Anthropic on claude.com, carries an "Account type" label with two values: Enterprise and API. The entry itself announces that the Files API, the Skills API, and Enterprise user management are stable APIs that developers can build on.